**Briefing: how the sample content brief is laid out and what follows it**

*Subject.* The retail boutique example for the content-strategy skill in Anthropic's Small Business plugin shows a finished content brief for a vintage clothing shop, labeled as ready for owner approval.

*Layout.* The brief has six parts, in this order:

1. Executive Summary
2. "Push hard (next 30 days)"
3. "Hold steady"
4. "Reposition / pause"
5. "Seasonal opportunity"
6. "Recommended offers"

After them, the example closes with "Next steps".

*The shortest part.* "Hold steady" holds a single category, high-waisted denim, described as a solid performer with 14% of revenue and ranked third in the shop. The brief advises keeping it in the feed's weekly rotation and not over-indexing on it.

*The offers.* Three types appear under "Recommended offers". A bundle combines a jacket, a tee and a belt into a styled outfit at a 5–10% discount. A flash sale in mid-July takes 15% off slower items to build traffic in that slow month. A free perk gives the first buyer a styling guide or a cleaning cloth.

*Approval and handoff.* The brief goes to the owner before any content is made from it, with the question "Does this feel right? Anything to adjust?" Once the owner approves, it is passed to the `social-content-engine` skill, which generates social posts, emails and graphics for the next 30 days. The plugin's README states a similar rule for all of its skills: every skill pauses before taking action, and nothing sends, posts or gets paid without the owner's say-so.